**Does Claude support Azure AD for single sign-on? And on which plans?**

Yes. Azure Active Directory is now called Microsoft Entra ID, and it can act as the identity provider for Claude single sign-on (SSO), which lets your people log in to Claude with their existing organizational accounts. Three kinds of Claude organizations can set it up: Team plans, Enterprise plans, and Console organizations. One condition applies to Console: a Console organization must have a parent organization before you can configure Entra ID SSO for it.